`cache_read_input_tokens` is the response field that a quick Claude prompt-caching health check inspects, and a healthy cache shows a nonzero value there. Two further conditions complete the check. Cache breakpoints must be set, and the cached prefix must contain no dynamic content. During a cost-reduction search, all three are confirmed again after every model or effort decision.